Does trying a documentation plugin mean getting credentials first? A hobbyist building a recipe app on weekends asked this before adding Context7, Upstash's third-party plugin for Claude Code. The answer is no, because the API key is optional. Without a key, the plugin connects anonymously and shares the anonymous rate limits, the caps on usage that apply to anonymous connections. A user who wants to use their own Context7 plan instead creates an API key in the Context7 dashboard at `context7.com/dashboard` and exports it as the `CONTEXT7_API_KEY` environment variable before launching Claude Code. The hobbyist can begin anonymously, accepting the shared limits, and create a key later if she wants her own plan to apply.